**Q: I'm streaming with message threads and I grab the id from the first event. Can I fire off the next turn right away?**

Not yet. With message threads (a Messages API beta, header `message-threads-2026-08-12`, that keeps a conversation on the server so later requests send only new messages), a streamed response gives you its `id` in `message_start`. Save it, but use it as `previous_message_id` only after `message_stop` arrives. A continue request sent earlier can return a 404.

Once `message_stop` has arrived, the next request carries the new messages plus this field:

```json
"thread": {"type": "continue", "previous_message_id": "<previous response id>"}
```

Leave `system` and `tools` out of that request, and send the beta header on it as on every request of the thread.